**Gathering context in Claude Code**

Gather context is the first stage Claude Code enters after receiving a prompt in its agentic loop, the cycle that continues with taking action and verifying results. During this stage Claude Code interacts with the model. The model returns one of two things: text, or a tool call. A tool call is a request that Claude Code itself can execute.